A Console Admin API key used with the beta Safety Cases API on Claude Platform is confined to one organization. It reaches the Safety Cases of the organization it belongs to and no others, even if that organization sits under a parent organization. Joining a parent organization also affects existing keys: those created before the organization joined lose their access, and requests made with them return 403. The remedy is to create another Console Admin API key.